**The Configure page as a channel manager check**

A Claude Tag channel's Configure page opens on claude.ai from the **Configure** link in any Claude reply in Slack. It doubles as a test of whether a channel manager, someone delegated to set up Claude for an assigned channel, is active. An active manager sees the **Default model** card, the repository card, and the access bundle card there. Ordinary members without the role don't see those cards, so an admin can ask the new manager to open the page and report what appears.